A team running a homework-checking service wants a dashboard showing how often Claude runs code. Their workaround scans every response's content blocks and tallies the ones that look like command calls.

The Messages API already reports this for the code execution tool, which runs Bash commands and file operations in a sandboxed container. The response's `usage` object has a `server_tool_use` entry, and inside it `code_execution_requests` records the tool's usage. It sits next to the token counts:

```json
{
  "usage": {
    "input_tokens": 105,
    "output_tokens": 239,
    "server_tool_use": {
      "code_execution_requests": 1
    }
  }
}
```

The team can log `usage.server_tool_use.code_execution_requests` together with `input_tokens` and `output_tokens` for each response and drop the block scanner. In this example, the value is 1. For cost planning, they should note that without `web_search_20260209` or `web_fetch_20260209` (or later), billing is based on execution time.